A lone computational biologist at a veterinary school has no labeled atlas of her own and hopes to borrow a model that someone else has already trained and shared online.

The scArches guide in the scvi-tools skill of Anthropic's bio-research plugin shows how to fetch a public atlas model from the HuggingFace Model Hub. It uses `hf_hub_download` from the `huggingface_hub` package and loads the result as a scANVI model, the type that is trained with labels and can transfer them to new cells:

```python
from huggingface_hub import hf_hub_download

model_dir = hf_hub_download(
    repo_id="scvi-tools/model-name",  # Replace with actual repo
    filename="model.pt",
    local_dir="./downloaded_model/"
)

atlas_model = scvi.model.SCANVI.load(model_dir)
```

The `repo_id` shown is a placeholder, so she has to swap in the name of an actual repository before running the code.